Filtering in Claude Managed Agents applies to both sessions and events. Sessions can be filtered by status. Events can be filtered by type and also by creation time. These options came with the additional filtering and sorting support released on May 6, 2026, for Claude Managed Agents, the managed agent harness that Anthropic launched in beta.